**I'm new to administering our Claude Console account. Claude Code users went over their workspace's limit and got a 429, though I'd read that limits we set ourselves give a 400. Which is right?**

Both are. In general, when Claude API usage reaches a spend limit that you configured yourself, requests return HTTP 400 with the error type `invalid_request_error`. The Claude Code workspace works differently because its limits are checked separately. A Claude Code request that goes over that workspace's limit can receive HTTP 429 instead, and that response carries a `retry-after` header. The 429 your users saw fits this behavior, so any monitoring you build for the Claude Code workspace should expect that status too.